Given a member's ID in the shell variable `USER_ID` and a key in `ANTHROPIC_API_KEY`, one command takes that member out of the organization through the Claude API. It sends a DELETE request with a bearer `Authorization` header and the version `2026-10-21`:

```bash
curl https://api.anthropic.com/v1/organizations/users/$USER_ID \
    -X DELETE \
    -H 'anthropic-version: 2026-10-21' \
    -H "Authorization: Bearer $ANTHROPIC_API_KEY"
```

The endpoint that this command calls is Remove User.